When reply drafts from a Claude Cowork sweep of unread Slack, Teams and Gmail messages should read more like the user's own writing, Claude can match a structure and voice if it has a sample, so the user places an example they like in the working folder. Knowing which parts deserve checking first is a separate need, met by one addition to the prompt: "flag anything you're not confident about".